Arbitrary shell command execution is a disclosed capability of one marketing connector in the Claude marketplace. The listing's wording is: "The connector can also execute arbitrary shell commands in an isolated sandbox with outbound network access." That sentence refers to Helena by Enrich Labs, the plugin that connects Claude to an autonomous AI marketing agent.